"Is this worth building?" is the question a founder reaches after working through four smaller ones. The founder starts with whether the problem is real, specific and frequent enough to support a product, then identifies exactly who has it and whether those people form a market. Next comes whether others already solve it, by what means and how well, and last, what a solution must do and whether the idea does it. This sequence, whose order is described as rough, is how Anthropic's Founder's Playbook for AI-native startups lays out the Idea stage.